A build engineer at a logistics firm runs one deployment job that sometimes works on staging and sometimes on production, each kept in its own Anthropic workspace. He asks whether a single login from his external identity provider yields a token that covers both at once.

It does not. According to the documentation for the `anthropic_federation_rule` data source in the Anthropic Terraform provider (public beta), a federation rule, which binds an external OIDC identity to Anthropic, evaluates its match conditions and mints an OAuth access token for the resolved target. That token is scoped to a single workspace where the rule is enabled. When the rule is enabled for more than one workspace, the caller chooses which one at exchange time, the moment the external identity's token is traded for the Anthropic access token. His job therefore picks staging or production on each exchange.